A small company with a recipe-planning service wants people who add its connector in Claude to get an account without filling in a registration form. The founder asks whether the route is stable enough to carry all new sign-ups.

The fitting feature is sign-up from your connector, in which a dialog box in Claude offers **Continue with Claude** to people adding the connector. It relies on signing in with Claude, which is a Beta Service. That means prerelease software provided under the company's agreement with Anthropic, such as the Commercial Terms of Service, and under the Service Specific Terms.

For the founder's decision, two consequences matter. Endpoints, parameters, and behavior can change while the beta lasts, so code written today may need revision. Signing in with Claude also might not be suitable for production use, which the team has to weigh before depending on it.